**I'm building a dashboard for a Claude Managed Agents session and want a panel for what the advisor contributes. Where should I listen?**

Listen on the session's event stream. In Claude Managed Agents, the advisor is a second model that the agent consults, enabled through the `advisor` member of the agent's `multiagent` block (`{"type": "enabled", "model": ...}`), and its advice is delivered as thread events on that stream.

If you have code written for the Claude API advisor tool (beta `advisor-tool-2026-03-01`), it probably scans `response.content` for `advisor_tool_result` blocks. That approach will not carry over, because Managed Agents does not deliver advice in those blocks. Build the panel on the thread events.